**Why does "Rewind to here" only work on my latest message? Anything older gives "Can't rewind to this message."**

That pattern appears when your Claude Code cloud session runs on a self-hosted runner with a Claude Code version before v2.1.246. On those versions, **Rewind to here** fails with "Can't rewind to this message" for every message except the newest one.

The fix is on the runner side. Ask whoever runs your organization's self-hosted runners to upgrade them, since the failure is tied to runners whose Claude Code version is older than v2.1.246.